Legacy system modernization is one of the common applications of agentic coding tools named in Anthropic's article "How to scale agentic coding across your engineering organization." Development teams use the tools to help migrate older codebases to current platforms. The article says projects that might have taken years can move faster, and it attaches a condition: these migrations still require careful oversight and testing to preserve business logic correctly.